**We collect OpenTelemetry data from Claude Code across many repos, and I'd love to know which repository each metric came from. I heard there's a variable for that now?**

You heard correctly. Claude Code 2.1.269 added `OTEL_METRICS_INCLUDE_REPOSITORY`, which tags OpenTelemetry metrics and events with `vcs.*` repository attributes, that is, attributes whose names begin with `vcs.`. The tagging covers both kinds of data, metrics as well as events.

A second variable matters for commits. Commit events get `vcs.ref.head.*` attributes with `OTEL_LOG_TOOL_DETAILS`. The repository tagging therefore comes from `OTEL_METRICS_INCLUDE_REPOSITORY`, while the `vcs.ref.head.*` attributes on commit events depend on `OTEL_LOG_TOOL_DETAILS`.